Archiving a Managed Agents environment makes it read-only, and the sessions that already exist on it continue. The Claude PHP SDK performs this with `$client->beta->environments->archive()`, a beta method that takes the environment ID. Archiving is separate from deletion, which is allowed only when no sessions reference the environment.

```php
$client->beta->environments->archive($environment->id);
```